An architecture firm's spec-summarizing vendor runs two backends on Amazon Bedrock: a web service that calls Claude through the Messages API, and a batch importer that uses `Converse`. Copying the request-building code from one to the other would put the client's IDs in the wrong places.

The firm is an end customer under Enterprise Frontier Safeguards (EFS), which keeps retained prompts and responses in customer-controlled storage. Each EFS request names the firm's Bedrock project and the user profile linked to it, and each API places them differently, streaming versions included:

- **Messages:** the project ID is the `anthropic-workspace-id` header, and `user_profile_id` is in the body.
- **`Converse`:** the project ID is `projectIdentifier` in the body, and `user_profile_id` sits inside `additionalModelRequestFields`.

Both backends send these requests to the `bedrock-runtime` endpoint in the project's Region.